Amara, a secondary-school careers adviser on Claude Pro, is taking part in her second research study with Anthropic. Her opinions have shifted since the first one, and she is curious whether the new answers are treated as coming from a stranger or are read alongside her earlier ones.

Both studies run on Anthropic Interviewer, the research survey tool on Claude Free, Pro and Max. Under the terms for sessions completed on or after March 23, 2026, a person who participates in more than one Anthropic Interviewer study may have their responses analyzed together. Anthropic does this to understand how perspectives change over time. Amara's answers across the studies may therefore be considered jointly, and a shift in views like hers is the kind of change that this analysis looks at.